**Q: I heard Omni kept its product simpler than a RAG design would have been, partly because of something it picked up from Anthropic. True?**

A: True, according to Chris of Omni in "The Claude Code guide for startups" (August 20, 2026). He said: "We took inspiration from [Anthropic's] file vs embedding approach, which emboldened us to keep things simple in our own product. We avoided a lot of complexity that would have come from a RAG pipeline." He named a second borrowing as well. Omni saw how Claude Code's harness was enabling users to do things in parallel, and it adapted some of those concepts into its own UI.